**Q: How are findings ordered in the Claude Security config interaction report?**

Two criteria set the order. The Configuration Interaction Audit, the third stage of the Claude Security plugin's attack-surface-analysis skill, ranks findings by the exposure of the affected security mechanism and by distance from the default configuration. Distance means how many changes an operator must make from the defaults to reach the dangerous combination. The audit's reasoning is that fewer changes make a combination likelier to be deployed. The evidence for each finding already includes the minimal change from the default configuration that realizes it, which is the quantity this ranking uses.